**Our vendor's scanner service uploads the images, so are Claude's bounding boxes useless to us?**

*A partner system attaches photos to our Claude API requests at whatever size it likes. The boxes Claude returns don't line up with the originals.*

The boxes are usable once you convert them. Claude returns pixel positions in the image it processed, meaning your upload after resizing to the model's limits. Compute that resized size from the uploaded dimensions with the Python helper below. Divide each coordinate by the resized width or height to get a normalized value, then multiply by the original's dimensions to land on the original. The defaults match standard-resolution-tier models, and high-resolution-tier models need `max_edge=2576, max_tokens=4784`. You must know the upload's pixel dimensions, which rules out PDF uploads.

```python
import math


def count_image_tokens(width: int, height: int) -> int:
    return math.ceil(width / 28) * math.ceil(height / 28)


def resized_size(width, height, max_edge=1568, max_tokens=1568):
    def fits(w: int, h: int) -> bool:
        return (
            math.ceil(w / 28) * 28 <= max_edge
            and math.ceil(h / 28) * 28 <= max_edge
            and count_image_tokens(w, h) <= max_tokens
        )

    if fits(width, height):
        return (width, height)
    if height > width:
        resized_h, resized_w = resized_size(height, width, max_edge, max_tokens)
        return (resized_w, resized_h)

    aspect_ratio = width / height
    lo, hi = 1, width
    while lo + 1 < hi:
        mid = (lo + hi) // 2
        if fits(mid, max(round(mid / aspect_ratio), 1)):
            lo = mid
        else:
            hi = mid
    return (lo, max(round(lo / aspect_ratio), 1))
```